A C# service that runs Claude on Foundry needs an extra NuGet package, because the Anthropic C# SDK distributes its platform clients separately. With that package installed, the service imports `Anthropic.Foundry` and works with `AnthropicFoundryClient`. If the same service later targets Vertex, the steps repeat with another package: the namespace becomes `Anthropic.Vertex` and the class becomes `AnthropicVertexClient`.

```csharp
using Anthropic.Foundry; // Foundry: AnthropicFoundryClient
// For Vertex: using Anthropic.Vertex; (AnthropicVertexClient)
```